Two analysts at an insurance brokerage compare notes. Claude can see Priya's screen and work in the apps she allows, while Tom gets nothing of the kind. Their administrator is puzzled, since she gave both of their teams a role that grants features in bulk.

The feature is computer use, which is in beta and rolling out to organizations gradually. On the Claude Enterprise plan, the two bulk options for custom roles treat it differently. Roles set to "All capabilities" include computer use. Roles set to "All generally available" don't include it, unless those roles are left selected when computer use is turned on.

Priya's role uses the first option and Tom's uses the second. The administrator can confirm this on each role's Capabilities tab in Organization settings > Roles. Setting Tom's role to "All capabilities" would include computer use, along with every other beta and research preview capability.